**Our config builds Claude model strings with something like `f"claude-{family}-{version}"`. A teammate says that's risky. Is it?**

Your teammate is right. The Claude API expects an exact, valid model ID, and a string that you assemble or guess will cause an API error if it turns out to be incorrect. Store the complete IDs as literal values and drop the template. Where a model has an alias, prefer it: Claude Opus 4.8, for example, is `claude-opus-4-8`. To see which IDs exist, ask the Models API instead of inferring them from a naming pattern. In the Python SDK, with `client` as your API client:

```python
for m in client.models.list():
    print(m.id, m.display_name)
```